Hoping to run without restrictions during tax season, an accounting firm deletes the $500 limit that it had put on a receipt-categorizing app. Requests start failing once the app's spend reaches $100, and the firm asks the developer why.

With Linked billing on Claude Platform (a beta feature that charges an app's Claude usage to the customer's organization), removing an app's own spend cap doesn't always leave it uncapped. The app falls back to the customer's default spend cap, and it has no cap only if no default exists. This firm has a $100 default.

The default isn't a shared pool. It applies in full to each linked app that has no cap of its own, so three such apps could each bill up to $100 a month. An Admin or Billing member can give this app a higher cap again on the Linked platforms page.